Silverfort uses the Claude Compliance API to map Claude identities and activity into its unified identity graph. Security teams use it to investigate access and surface risks such as dormant privileged users, incomplete offboarding, SSO (single sign-on) bypass, public artifacts, exposed tunnel secrets, and ungoverned MCP (Model Context Protocol) servers. The Compliance API is available to Claude Enterprise plans and Claude Platform customers.